**Tool call passed, old CA revoked. Any leftovers from replacing the CA that setup generated for our Helm tunnel?**

Two kinds: setup tokens and a Secret. Replacing a setup-created certificate authority (CA) on a Claude Enterprise MCP tunnel requires a setup token, which an Owner creates for the setup run. You keep it until the tool-call test passes, and yours has.

Ask an Owner to open **Setup tokens** on the tunnel's page in claude.ai and revoke every token that you got for this replacement, including extras from retries. Tokens that are already revoked need no action. Because you're on Helm, also delete any `tunnel-setup` Secret, which is where the token was stored in the cluster. A Docker Compose install needs only the token revocation.